**Where is the Unified Claude setting in the admin console?**

*We manage Claude Desktop on 3P from the Enterprise Admin Console rather than MDM. I've been clicking around and can't find how to control the combined chat and task tab.*

In the Enterprise Admin Console, open **Organization settings** and go to the **Capabilities** page under **Desktop 3P**. The **Unified Claude** switch is there, under **Allowed surfaces**. It controls Unified Claude, the feature that gives users of Claude Desktop on third-party platforms (3P) a single **Claude** tab for quick chats and longer agentic tasks. Organizations that deploy through MDM or a bootstrap server use a different control, the `desktopHome` configuration key.